An investigator at a health plan faces a large pile of paid claims and needs a way to find suspicious billing and get it into a form her team can work with.

The `fraud-detection` skill in Anthropic's Claude for Healthcare plugin is listed for payers and performs fraud, waste and abuse (FWA) detection. It combines three parts: a deterministic sweep with 22 detectors, LLM adjudication (judgment by a language model), and investigator packets. According to the README at the root of the anthropics/healthcare repository, the skill screens a Medicare/Medicaid claims corpus and produces ranked, fully-cited investigation referrals for an SIU or program-integrity team. The plugin is experimental, provided as-is for evaluation against test or sandbox systems, and should not drive coverage decisions without qualified human review. The skill is located at `skills/fraud-detection`.